**Q: The advisor tool is ZDR eligible, so I take it that it's HIPAA eligible as well?**

No. The two statuses are separate, and for the advisor tool they differ. Its HIPAA status is not eligible. Its zero data retention (ZDR) status is eligible, with restrictions that apply to Covered Models such as Claude Opus 5.6.

The advisor tool is the Claude Platform beta feature that lets a faster executor model consult a higher-intelligence advisor model mid-generation. Both statuses apply to the `/v1/messages` endpoint when it is used with the `advisor` tool. A request there can therefore fall under a feature that is ZDR eligible while that same feature remains not HIPAA eligible.